Writing the changelog for a new release of the Claude Agent SDK for Python is a job that the project has set down as a custom command for Claude. The command describes itself as "Generate changelog for a new release version". Its definition is a Markdown file in Anthropic's GitHub repository anthropics/claude-agent-sdk-python, stored at this path:

```
.claude/commands/generate-changelog.md
```